The Key Metrics Dashboard in the performance-report skill of Anthropic's Marketing plugin is a summary table of core metrics with six columns:

```
| Metric | This Period | Prior Period | Change | Target | Status |
```

The Status column takes one of three values. On track means meeting or exceeding target. At risk means below target but within acceptable range. Off track means significantly below target.